# Three symptoms after adding a fallback chain to a `claude-fable-5-2` request

Server-side refusal fallbacks are a Claude API beta that re-runs a request on another model when Claude Fable 5.2 declines it. Compare failing TypeScript SDK code against this known-good call:

```typescript
const response = await client.beta.messages.create({
  model: "claude-fable-5-2",
  max_tokens: 16000,
  betas: ["server-side-fallback-2026-07-01"],
  fallbacks: [{ model: "claude-opus-4-8" }],
  messages: [{ role: "user", content: "..." }],
});
```

**Symptom: the call returns a 400.** Inspect the string in `betas`. An array in `fallbacks` works with `server-side-fallback-2026-06-01` or `server-side-fallback-2026-07-01`, and every other `server-side-fallback-*` value is answered with a 400. Writing `fallbacks: "default"` narrows the choice, since that scalar form requires `server-side-fallback-2026-07-01`.

**Symptom: `response.content` holds a block that the renderer does not know.** A block whose `type` is `"fallback"` is expected. It marks a switch point, and the API adds one for each model that ran and declined in the turn. The declining model is in `block.from.model`, and the model that carried on is in `block.to.model`:

```typescript
for (const block of response.content) {
  if (block.type === "fallback") {
    console.log(`switch: ${block.from.model} -> ${block.to.model}`);
  }
}
```

The absence of such a block proves little. Sticky turns, which a fallback model serves without a switch point appearing in the content, carry none.

**Symptom: `stop_reason` is still `"refusal"`.** This outcome does not show that the parameter was ignored. A fallback model is able to refuse too, and `"refusal"` on the final response means the entire chain declined. For the call above, that is both `claude-fable-5-2` and `claude-opus-4-8`.